A junior developer inherits a config file with two long, unlabeled identifiers and a script that looks up someone's Workspace membership. He can't tell which string is the person and which is the Workspace, and he doesn't want to swap them in the URL.

The prefixes in the example response of the Claude API's Get Workspace Member endpoint help him sort them out. There, the user ID begins with `user_`, as in `user_01WxYzAbCdEfGhJkMnPqRsTu`, and the Workspace ID begins with `wrkspc_`, as in `wrkspc_01AbCdEfGhJkLmNpQrStUvWx`.

The path is `/v1/organizations/workspaces/{workspace_id}/members/{user_id}`, so the Workspace ID comes first. Using the example IDs, the request looks like this:

```
GET /v1/organizations/workspaces/wrkspc_01AbCdEfGhJkLmNpQrStUvWx/members/user_01WxYzAbCdEfGhJkMnPqRsTu
```